**Decision guide: should your organization turn on sensitivity label blocking in Claude?**

**What do you want to limit?** The feature fits when people should keep their Microsoft 365 access while Claude stays away from content carrying certain Microsoft Purview sensitivity labels. It covers the Microsoft 365 connector and Claude for Excel, PowerPoint, Word, and Outlook, and it restricts Claude even where the user has access. To change what people themselves can open, use your own access controls: label blocking leaves permissions alone, and it doesn't cover every file or surface, so it shouldn't stand in for those controls.

**Are you eligible?** You need an Enterprise plan, where the feature is in beta. Any of these rules it out:

- HIPAA enabled
- FERPA terms
- zero data retention terms
- a hybrid deployment
- a government or national cloud

**Who will manage it?** An Owner, a Primary Owner, or someone in a custom role with Owner access can. An Admin can't, and a custom role holding only the Privacy permission can't either. That person connects a Microsoft Entra tenant, and each Claude organization can connect just one.

**Where does your labeled content live?** The connector checks labels on Word, Excel, and PowerPoint files, PDFs, and MP4 videos.

**Do people use OneNote, Loop, or Whiteboard through the connector?** Plan for a side effect. While your list has at least one label, the connector refuses those items regardless of their label, so an unlabeled OneNote item is refused along with the labeled ones.